The Claude Admin API handles requests that remove access, such as removing a member from the organization or a workspace. A failed removal request leaves the access in place, so automation should check that each one succeeds. This Python SDK call removes an organization member and prints the returned ID. In a Claude Console organization, run it with an `org:admin` access token in `ANTHROPIC_AUTH_TOKEN` and with `ANTHROPIC_API_KEY` unset.

```python
client = anthropic.Anthropic()

removed_user = client.organization.users.remove("user_01WxYzAbCdEfGhJkMnPqRsTu")

print(f"id: {removed_user.id}")
```